A freelance programmer has assembled a client's request, some explanatory text and the screenshots from a recorded invoicing task. What remains is the request that hands all this to Claude along with the ability to act on a screen.

Anthropic's May 13, 2026 article "Best practices for computer and browser use with Claude" shows that request in its workflow playback example, where a recorded demonstration is replayed as context. The example calls `client.beta.messages.create` with the model `claude-sonnet-4-6`, `max_tokens=4096` and the beta `computer-use-2025-11-24`. It declares one tool of type `computer_20251124`, named `computer`, with a 1280 by 720 display. Those two display values set the coordinate space in which the model returns clicks. The variable `content` holds the prompt, the context block and the labeled screenshots.

```python
import anthropic

client = anthropic.Anthropic()

response = client.beta.messages.create(
    model="claude-sonnet-4-6",
    max_tokens=4096,
    betas=["computer-use-2025-11-24"],
    messages=[{"role": "user", "content": content}],
    tools=[{
        "type": "computer_20251124",
        "name": "computer",
        "display_width_px": 1280,
        "display_height_px": 720,
    }],
)
```